# Decision Guide: Which Inspection Step Fits Which Action in a Claude Agent?

One rule applies across agents built on Claude: follow every action with some form of verification or inspection that confirms the desired outcome was reached. This observing of results is called *environment inspection*. The form it takes depends on what the agent is touching.

| The agent is working with | Inspection step | Where it comes from |
|---|---|---|
| A graphical interface, through computer use tools | A screenshot after each action | Returned automatically by the tools |
| A code file such as `main.py` | Reading the file before editing it | A step to include when building the agent |
| A generated video | Screenshots extracted at regular intervals with FFmpeg | An instruction in the system prompt |

**Graphical interfaces.** Computer use tools send a screenshot back automatically each time Claude acts. Claude relies on these snapshots to understand the environment's new state and to measure its progress on the task.

**Code files.** Here an inspection comes before the change. If Claude is to add a new route to `main.py`, it should first read the file to understand its structure. Doing so prevents errors and keeps the modification consistent with the existing code.

**Videos.** For a video creation agent, you can ask for a visual check in the system prompt:

```text
Use FFmpeg to extract screenshots from the video at regular
intervals to confirm visual quality.
```

Two of the three rows involve screenshots, with one difference: computer use tools supply theirs automatically, while the video frames come from Claude running FFmpeg as instructed.